The **Subject prefix** in Claude Tag is the common beginning of the `sub` claim in every identity token issued for an organization's agents under Federated agent access:

```text
wimse://identity.anthropic.com/org/<your organization ID>/agent/
```

It is displayed in four dialogs: **Connect a gateway**, **Connect an AWS role**, **Connect a Google Cloud identity**, and **Connect an authorization server**. For a specific channel's full subject, which adds the agent ID, look on that channel's **Advanced** tab in the console.